**Our CI always fetches the newest archive before running Helm. For config-only changes to self-hosted Claude Managed Agents that's harmless, since the chart is just templates, isn't it?**

It can do real damage. The server Helm chart deploys its own release's image unless your values set `image.tag` or `image.reference`. A `helm upgrade` from a newer archive can therefore upgrade both your servers and your database, skipping the backup that an upgrade calls for. Pin the CI job to the archive of the release you have installed, and run this from its top directory with all your current values files and `--set` values:

```bash
helm upgrade cma-server kubernetes/server/chart --namespace cma-server --wait
```

Handle a version change separately, through the upgrade procedure.